`claude-lock.json` records the IDs of the Claude Managed Agents resources that the `ant` CLI's `ant apply` command created. Keep it beside the definition files, and commit both in a repository, because the next `ant apply` creates duplicates when the lockfile is missing. Entries are keyed by the path that the plan printed:

```
resources["./agents/<name>.md"].id
```

Copy the IDs the app needs (agent, environment, and the deployment for a scheduled agent) into its config or env vars once, so the running app has no dependency on the lockfile.